How greasy is too greasy, and how much surface should a binder bury against its target? A structural biologist reviewing a colleague's predicted complexes wants reference points for both questions.

The reference panel in the binder-gauntlet back-tests (`backtests.md`, in Anthropic's anthropics/life-sciences repository) supplies them. GRAVY, the mean Kyte–Doolittle hydropathy of a sequence, ranges from −0.90 to 0.04 across all 24 reference proteins, and from −0.77 to −0.11 for the 16 marketed or clinical ones. Surface buried in the interface on the binder side ranges from 572 to 1,744 Å² across the 15 references that have a complex structure, and from 590 to 1,744 Å² for the 9 marketed or clinical references among them.

One caution applies when she tabulates these. The references' surface numbers come from experimental structures and a design's come from a predicted complex, so the table should say which is which.